To predict whether an AI model is on solid ground with a subject, consider how that subject showed up in its training data. Did it come up often? Was it covered in recent material, counting only what falls inside the training period? Was it treated consistently? A topic that is frequent, recent in training, and consistent sits in what the AI Capabilities and Limitations course from Claude Academy calls the capability zone.